Ingrid runs developer tooling at a game studio. She plans to restrict Claude Code to centrally deployed permission rules but has two worries: that the studio's official skills will lose their tool lists, and that skills which forbid certain tools will stop forbidding them.

Neither happens, provided the official skills come from managed settings, the settings that an organization deploys. When `allowManagedPermissionRulesOnly` is set, Claude Code v2.1.282 or later ignores the `allowed-tools` frontmatter field in skills from places such as a repository's `.claude/` directory or a developer's `~/.claude/skills/`. Skills from managed settings keep their `allowed-tools`, and so do bundled skills. A skill's `disallowed-tools` field still applies as well. If Ingrid needs a studio skill to retain its `allowed-tools`, managed settings are a source where the field survives.